Grace, a QA engineer, answers dozens of approval questions a day in Claude Code and moves through the choices quickly with the keyboard. She has noticed that the selection no longer loops around when she presses an arrow key one time too many, and asks whether her terminal is at fault.

Her terminal is fine. In Claude Code 2.1.327, the arrow keys on most permission prompts were changed to stop at No instead of wrapping around. Number keys follow a related rule: typing a number past the last answer moves the selection to No.

So on a prompt with three answers, typing 4 takes Grace to No. The change covers most permission prompts, which means she may still meet one that behaves differently.